To analyze an organization's Claude Academy activity in a spreadsheet, expect a separate row for each learner and course pair. Identify people by `claude_account_id`, because `learner_email` is sometimes empty. Courses are described by `course_slug` and `course_title`. Progress sits in `state`, whose values are Enrolled, In progress, Completed, Badge earned, and Withdrawn, while `enrolled_at`, `completed_at`, and `badge_issued_at` carry UTC times. The file with this layout is the CSV download from Org reports.